To find a stored Claude API login on disk, look for a `credentials/<profile>.json` file with the tokens and a `configs/<profile>.json` file with the settings. Anthropic's `ant` CLI keeps both under one directory. By default that is `~/.config/anthropic/` on macOS and Linux and `%APPDATA%\Anthropic` on Windows; a macOS or Linux machine with `XDG_CONFIG_HOME` set has `ant` using `$XDG_CONFIG_HOME/anthropic`. The environment variable that decides this directory is `ANTHROPIC_CONFIG_DIR`.